Customer-owned storage for Enterprise Frontier Safeguards (EFS) means using your own Google Cloud Storage bucket. On Claude Models on Google Cloud (Anthropic managed), where EFS is in beta, set up a new bucket that serves this one organization alone. An organization that already has a bucket can use that one. Create and test the bucket first, before you turn on EFS for any workspace.